`messages = append(messages, resp.ToParam())` stores Claude's reply in the conversation history of a manual tool loop written with the Go SDK. Its position is right after the error check on `client.Messages.New`, ahead of any look at `resp.StopReason` and ahead of tool processing. Whichever path the loop takes next, resuming a `pause_turn` or adding tool results, the assistant turn is already in `messages`.

```go
resp, err := client.Messages.New(context.Background(), anthropic.MessageNewParams{
    Model:     "claude-opus-5-6",
    MaxTokens: 16000,
    Messages:  messages,
    Tools:     tools,
})
if err != nil {
    log.Fatal(err)
}
messages = append(messages, resp.ToParam())
```